If the server omits a key, a stream fixture should omit it as well instead of giving it the value `null`, in line with modeling fixtures on what the server actually sends. Keys and IDs inside fixtures must look plainly fake. An environment variable or other process state that a test changes has to be restored by that test, and cases varying only by input are combined into a single parameterized test. The `CLAUDE.md` of anthropic-sdk-typescript lists these among its testing rules.